Updating a prompt that was written for an earlier generation of Claude, improving how a prompt handles tool use or thinking, and checking where one model departs from the others are all prompt engineering jobs with a single reference on Claude Platform. That reference applies to current Claude models, among them Claude Haiku 4.5 and Claude 4.6 and later models. It handles these jobs under migration considerations, general techniques, and model-specific guidance, and its general techniques also cover general principles, output and formatting, agentic systems, and capability-specific tips. Anthropic titles it "Prompting best practices."